**Flashcards: PDF costs and companion features on the Claude API**

*Front:* Does a PDF carry a surcharge?
*Back:* It does not. Standard API pricing applies, without additional PDF fees.

*Front:* What determines a PDF's token count?
*Back:* The total text extracted from the document and its number of pages.

*Front:* How many text tokens does one page use?
*Back:* Typically 1,500–3,000. Content density decides where a page falls, and the range is typical, not a limit.

*Front:* How many tokens does the image of a page use?
*Back:* Every page is also converted into an image, which uses 1,568 visual tokens at most.

*Front:* Does that image ceiling change with the model?
*Back:* It holds on every model. The API fits page images within the limits of the Standard resolution tier.

*Front:* Estimate a 25-page brochure.
*Back:* Text is typically 37,500–75,000 tokens, and page images add up to 39,200 visual tokens.

*Front:* The typical range is too wide for a budget. What gives an estimate for one specific file?
*Back:* Token counting, run on that PDF.

*Front:* Which feature suits a backlog of thousands of brochures?
*Back:* Batch processing handles documents at high volume. The Message Batches API processes many PDFs in one request.

*Front:* The application needs prices and product names from each brochure passed to one of its tools. Which feature applies?
*Back:* Tool use. Combined with PDF support, it lets Claude extract specific information from documents for use as tool inputs.